**Q: My Okta token exchange with Anthropic comes back 401 "Authentication failed" and nothing else. Am I missing a detail field in the response?**

You aren't missing anything; that response is opaque. When a Workload Identity Federation exchange (an Okta JWT traded for a Claude API access token) fails, it can return `401` with an `authentication_error` and only the message `Authentication failed`. The reason for the denial is shown in the Claude Console, on the authentication history page at `platform.claude.com/keys/workload-identity?tab=history`. Open that page and read the deny reason before changing configuration. If you want a first suspect on the Okta side, check the federation issuer's `issuer_url`, since a mismatch there is the most common cause.